The Hardware Buddy window in the Claude desktop app is where a claude-desktop-buddy device gets paired. First enable developer mode through Help → Troubleshooting → Enable Developer Mode. Then choose Developer → Open Hardware Buddy…, click Connect and pick the device from the list. On the first connect, macOS prompts for Bluetooth permission, which must be granted. After pairing, the bridge between app and device auto-reconnects whenever both sides are awake.